The code execution tool on the Claude API is declared once but exposes two sub-tools to Claude without extra setup:

```json
{"type": "code_execution_20250825", "name": "code_execution"}
```

The first, `bash_code_execution`, runs shell commands in the sandboxed container. The second, `text_editor_code_execution`, views, creates, and edits files there, which includes writing code. Claude can use either one or combine them within a single request, and the calls appear in the response under these sub-tool names.